**Tracking version, modules, auth and receiver for Zoom Rivet**

To record compatibility across Rivet versions, modules, auth flows and receiver types, a project built on Zoom Rivet can maintain its own local table. The four axes are named `rivet_version`, `modules_used`, `auth_flows` and `receiver_type`, crossed against one another. This local compatibility table is a recommendation of the Rivet SDK skill, which ships in the partner-built Zoom plugin for Claude.